`DocumentBlockParam::from_file_id(&file.id).into()` produces a content block from a PDF uploaded to the Files API with the Anthropic Rust SDK. The ID is passed by reference, and `.into()` converts the result so that it fits in the same array as a text block. `DocumentBlockParam` and `ContentBlockParam` are both imported from `anthropic::types::messages`.

```rust
use anthropic::types::messages::{ContentBlockParam, DocumentBlockParam};

let question = MessageParam::user([
    DocumentBlockParam::from_file_id(&file.id).into(),
    ContentBlockParam::text("Summarize this report."),
]);
```